A head of IT at a consulting firm is writing a budget request for Zoom call-quality data and has to explain to the finance director what the team would do with it. The QSS monitoring guide in the partner-built Zoom plugin for Claude lists five use cases for Zoom QSS (Quality of Service Subscription).

Network monitoring tracks network quality across the organization. Troubleshooting means diagnosing call quality issues in real time. Capacity planning draws on an understanding of bandwidth usage patterns. SLA compliance monitors meeting quality for SLA (service level agreement) reporting. Proactive alerts notify IT when quality degrades. All five rest on the near real-time telemetry that QSS provides for Zoom Meetings, Webinars and Phone.